The Kpler MCP connector, which gives Claude read-only access to Kpler's maritime and commodities intelligence, is built for people who already use Kpler day-to-day. Its Claude marketplace listing names four such groups: analysts, traders, compliance officers, and operators. These users can ask Claude their questions about Kpler data in plain English.